Reviewing answers from a Claude prompt over appliance manuals, a support engineer spots two troubles. Some answers bring in general repair advice that the manual never gives, and nothing double-checks an answer before it goes out. Claude Academy's Introduction to Evals course lists a fix that matches each, among its five standard ways to make unsupported answers (ones the document doesn't back up) rarer. For the borrowed advice, restrict outside knowledge: tell the model to answer from the document alone and to leave out what it learned in training. For the missing check, add a verification pass: send a second request whose job is to check the answer the first request gave. The first is an instruction to the model, while the second adds another request to his workflow.